Twenty-two providers had plugins that accepted a Claude account as of December 16, 2026, and two more, HubSpot and Plaud, were described by Anthropic as coming soon. The available ones were Airtable, Apollo, Clerk, Consensus, Descript, Evernote, Harvest, HyperFrames, Lucid, monday.com, Netlify, Runway, Sentry, Supabase, Supermetrics, Vercel, vidIQ, Webflow, Wix, WordPress.com, Zapier and Zoho. This was the launch list for the beta of Anthropic's Sign in with Claude.